**If I share a Claude deck with coworkers, can all of them change my slides?**

Only the ones you allow. When you share a design, deck or doc made as a Claude artifact (these three types are on paid plans), you add people by name or email and set each person's permission. Designs and decks offer three levels: view, comment, or edit. Docs offer two, view and edit. So your manager could comment on a deck, a co-presenter could edit it, and the rest of the team could just view it.

An artifact is private until you share it, and every recipient needs a Claude account to open it. Sharing settings are changed on desktop or web, not on mobile.